**Q: Claude Code diff mod: entry point, and which events?**

The module is `hooks/register.ts`, and everything under `hooks/` is its parts. A mod is a Claude Code plugin whose behaviour lives in such a hooks module; this one provides the `/diff` pane. It hooks these events:

- `session.start`
- `ui.render` of `PromptHint` and of `Pane`
- `command.run` of `diff`, `clear` and `resume`
- `ui.close`, `ui.scroll`, `ui.focus` and `ui.key` for the pane, the last for the left and right arrows
- `tool.call` of `Edit`, `Write`, `NotebookEdit`, `Bash` and `PowerShell`
- `turn.complete`
- `prompt.submit`